**Which MCP proposal turned down deprecation, the status quo and a flag**

Discouraging unprompted server requests, leaving the wording ambiguous, or adding an opt-in capability were the three ways the Model Context Protocol (MCP) could have handled servers that ask clients for roots, sampling or elicitation on their own initiative. All three lost to a firm rule: `roots/list`, `sampling/createMessage` and `elicitation/create` must each be tied to a request the client sent first, while pings stay exempt. That rule came from SEP-2260, a Standards Track proposal dated 2026-02-16. It has reached Final status and does not reflect later protocol changes.